**An unanswered `tool_use` survives a non-streaming PHP request**

Whether a dangling tool call gets cleaned out of history in PHP depends on how the request is sent. Take a stored Claude turn that holds a `fallback` block, meaning another model took over, plus a `tool_use` that was never answered. A streaming request loses that `tool_use` automatically, and a non-streaming one doesn't. In both modes the `fallback` block is removed, while the remaining pre-handover blocks, thinking and `connector_text` among them, need your own filtering. This is how `RefusalFallbackMiddleware`, the PHP SDK's beta client-side fallback middleware, behaves.